Research, a Claude feature, can produce a report that has no entry in a message's `artifacts` array, the list of versioned documents that the assistant generated or updated. The exception affects Get chat messages (`GET /v1/compliance/apps/chats/{chat_id}/messages`) in the Claude Compliance API, which is available only to Claude Enterprise organizations. The report is still retrievable: when it is missing from `artifacts`, its text is in the message's `content`.